A hotel chain's knowledge-base importer pulls material out of staff claude.ai chats. Uploaded PDFs download fine, but the developer is unsure which identifier to send for the documents Claude drafted, since those entries carry two.

In the Compliance API, available to Claude Enterprise organizations, each message from Get chat messages lists downloadable items in three arrays, and each array has its own content endpoint. The array decides both where the request goes and which field to send. Entries in `files` and `generated_files` are downloaded by `id`. Entries in `artifacts`, the versioned documents Claude wrote or updated, are downloaded by `version_id`. This Python loop records both choices:

```python
queue = []
for msg in chat["chat_messages"]:
    for name in ("files", "generated_files"):
        for entry in msg.get(name) or []:
            queue.append((name, entry["id"]))
    for entry in msg.get("artifacts") or []:
        queue.append(("artifacts", entry["version_id"]))
```

Requests need a Compliance Access Key with the `read:compliance_user_data` scope.